Say your backend must turn quarterly numbers into a slide deck through the Claude API. Nothing has to be uploaded first, because Anthropic already ships a package for PowerPoint work. Name it in the request's `container.skills` list with the `skill_id` `pptx`, and include the code execution tool, which is required. Swapping in `xlsx`, `docx` or `pdf` covers Excel, Word or PDF jobs instead. These four identifiers point to the pre-built Agent Skills.